Why would a pub-quiz bot read nothing from the cache when it sends identical instructions every round? Its author has verified that the text is a constant, and the API agrees that nothing moved.

The agreement comes from cache diagnostics, the Claude Messages API feature that compares a request with the one named in `previous_message_id`. Here a real ID was sent, the response carried `diagnostics: null`, and `usage.cache_read_input_tokens` was zero. That combination, which also covers a low count, means the requests match but there was no cache entry to read. Two causes need checking:

1. The entry expired before the next request arrived, which is worth suspecting if rounds are separated by long breaks.
2. The prompt is shorter than the minimum cacheable length, which is worth suspecting if the bot's instructions are brief.

Searching for an accidental edit would not help in either case.